New hires on Gabriel's platform team keep asking how code gets from a merge to production. His slide of boxes and arrows does not land, and he would like a short animation without learning an animation tool.

Claude Code bundles a skill for this, `/motion [brief]`. It makes a new animation from a written brief and delivers it as a Claude Motion artifact:

```
/motion an explainer of how our deploy pipeline works
```

Where he runs it matters. The skill is available in local sessions in the Desktop app and in Anthropic-hosted cloud sessions, but not in the terminal or IDE extensions. Gabriel normally works in the terminal, so he opens the Desktop app for this job. He also needs Claude Code v2.1.323 or later and a Team or Enterprise account where the Motion template is available.